**We're wiring an MCP client up to the Conviso Platform. Which Conviso MCP Server tools deal with projects and assets, and is there anything for links?**

For projects, the Conviso MCP Server lists four tools: `get_projects`, `get_project`, `get_project_types` and `get_project_statuses`. Assets have a singular and plural pair, `get_asset` and `get_assets`. There are also two URL tools, `create_project_url` for projects and `create_issue_url` for issues.

```
get_projects
get_project
get_project_types
get_project_statuses
get_asset
get_assets
create_project_url
create_issue_url
```

Creating projects and assets is among the server's curated write shortcuts, which cover the most common writes to the Conviso Platform.